**Continuing the conversation after running a file edit for Claude**

Having applied an edit that Claude requested through the text editor tool, your application makes another Messages API call so that Claude can continue. Three parts go into the history, in order: the prior messages, Claude's assistant turn (its text block and its `tool_use` request), and a user turn holding the `tool_result` that reports the outcome. These fill the `messages` parameter. The tool is declared once more in the `tools` parameter, which in the Python SDK, for Claude 4 and later models, reads:

```python
tools=[{"type": "text_editor_20250728", "name": "str_replace_based_edit_tool"}]
```